**We never upgraded, so our tunnel is still pre-3.0.0. The leak response calls for checking it. To be safe, should I have an Owner revoke its certificates up front?**

No, leave every certificate in place for now. For a Claude Enterprise research preview MCP tunnel whose page says "Use connect tokens for this tunnel" or shows a **Beta token**, a release before 3.0.0 changes who does the check: ask your Anthropic account team for it, and revoke no certificate until then.

Revoking early also has a cost. When a certificate authority (CA) is revoked, requests fail immediately on any install that still uses it, until an Owner adds it again or you replace it. A CA whose key could be exposed must never be added again.